```text
'{model}' does not support the `fallbacks` parameter.
```

The Claude API returns this message as a 400 `invalid_request_error` when a request lists fallback models for a model that has none. Claude Haiku 5.5 is one such model. The parameter belongs to server-side fallback, the beta that retries refused requests on another model. Take `fallbacks` out of the request and handle the retry in the client.